**The MCP Best Practices guide**

MCP Best Practices is a reference file of the mcp-builder skill in Anthropic's anthropics/skills GitHub repository. The skill describes it as universal guidelines for MCP (Model Context Protocol) and places it among the core documentation to load first. It covers server and tool naming conventions, response format guidelines (JSON vs Markdown), pagination best practices, transport selection (streamable HTTP vs stdio), and security and error handling standards.